A data analyst on Claude Max has heard he can wipe his usage clean once over the holidays. He plans to save that for a big report on December 29, after first dropping to Pro to cut costs.

Both parts of the plan fail. The Holiday 2026 usage promotion includes one limit reset, and it must be used by December 24, 2026 at 11:59pm PT or it expires. Moving to a smaller plan makes it unusable. The reset goes only to plans that started, and seats that were added, before December 21, 2026 at 10am PT. HIPAA-enabled organizations don't get it. Moving to or from a Team plan may lose it, and so may letting a plan end and buying it again. He should stay on Max and spend the reset before the December 24 deadline.